**Questions and answers: background usage and cost reporting in Claude Code**

*Can Claude Code use tokens when I'm not typing?*
Yes. Two features, session recap and idle compaction, can consume tokens while you are idle. Each can be turned off.

*What do prompt suggestions cost?*
With prompt suggestions on, Claude Code follows each of Claude's responses with a short request to the model your session is using, asking for a suggested next prompt. Because the request reuses the conversation's prompt cache, it consists mostly of cache reads and a few output tokens. Claude Code skips it while your account is near or at its usage limit. Turning prompt suggestions off stops these requests altogether.

*How do I learn which habit is costing me the most?*
On a Pro, Max, Ultra, Team, or Enterprise plan, run `/usage` at the Claude Code prompt. The breakdown recommends a change for any behavior responsible for 10% or more of your recent usage. Long context and cache misses are among the behaviors it covers.

*Cost reporting looks different from before. Is that expected?*
It can be. Claude Code is updated regularly, and updates may alter how features work, cost reporting included. Check which version you are running from the command line:

```bash
claude --version
```

*Who answers questions about my bill?*
Billing questions about your account go to Anthropic support.